The Optimization Function Selection skill in the bio-research plugin, published in Anthropic's knowledge-work-plugins GitHub repository, helps scientists define how a project's impact should be judged. Its closing reminder says: "Impact assessment isn't about ego—it's about ensuring work matters in the way the scientist wants it to matter." The same note adds that explicit framing prevents years of misalignment.